A `cache_control` breakpoint tells the Claude API where a cacheable prompt prefix ends, and the cache key comes from the exact bytes rendered up to that point. For requests that share a large fixed preamble, such as few-shot examples, retrieved documents or instructions, and differ only in the final question, the breakpoint belongs on the end of the shared portion. Setting it at the end of the whole prompt pulls the changing question into the key. Each request then writes its own distinct cache entry, and no later request ever reads one.